The AthenaHQ plugin for Claude, which connects to a platform for measuring and improving how brands appear across AI answer engines, lists tools for creating, editing and approving items. They include:

- `add_brand_facts`
- `approve_brief`
- `create_content`
- `create_location`
- `create_pillar`
- `create_prompts`
- `create_saved_view`
- `create_topic`
- `edit_content`

Six of these nine names begin with `create_`.